A team that sees too many false positives in an automated pull request review has two steps to try. One is to state more specifically in CLAUDE.md, the file of repository guidelines, what matters. The other is to look again at the flagged item and ask whether it is in fact a valid issue. A default confidence cutoff of 80 is already in place and is described as removing most false positives. This guidance comes from the README of Anthropic's Code Review Plugin (claude-plugins-official repository) and applies to its `/code-review` command.